**Three bugs drop reasoning on Claude Fable 5.2. I'm sorting them by failed requests. Sound right?**

Sort by turns of reasoning lost instead. With preserved thinking on the Claude API, each `thinking` block's signature records the system prompt, tools and messages before it, so one edit to earlier history invalidates every later block. A stale block fails again on each request that replays it, which inflates per-request counts.

The replay probe, which re-sends test conversations and counts dropped blocks, gives a per-conversation summary with two values you need: `distinct_dropped_blocks` and the pattern diagnosed at the first break. Group conversations by that pattern, add up `distinct_dropped_blocks` within each group, and start with the cause that has the highest total.